A contractor inherits the Python backend of a laundromat app in which Claude reports which dryers are free. The loop was written by hand, has no comments, and looks like a tangle of dictionary keys.

Five elements of the Claude API's tool-use protocol explain all of it:

- `stop_reason` is a response field, and the value `"tool_use"` means that a tool call is needed.
- A `tool_use` block is Claude's request, holding the tool name, a unique `id` and the structured `input`.
- A `tool_result` block is what the app sends back after running the function.
- `tool_use_id`, a field on the result, matches the `id` of the call being answered.
- `is_error: true` marks a result as a failure and accompanies the error text.

The contractor can label each part of the dryer loop with one of these five and check that none is missing.